When a review from Anthropic's product-legal plugin seems too cautious, too loose or framed wrongly, the plugin's setup skill says the fix usually lies in the configuration. It names the escalation matrix, the review framework categories and the risk calibration tables as what people tune most. A quick change means editing the CLAUDE.md file by hand. Re-checking connections takes `/product-legal:cold-start-interview --check-integrations`, and redoing the whole interview takes `/product-legal:cold-start-interview --redo`. Both flags belong to the cold-start-interview skill.